**Our Go config has a `reasoning: off` toggle. What should it send, and does it work on the newest Claude models?**

In the Anthropic Go SDK, the off value for the `Thinking` field is:

```go
Thinking: anthropic.ThinkingConfigParamUnion{OfDisabled: &anthropic.ThinkingConfigDisabledParam{}},
```

Your toggle can't send that to every model, though. Claude Opus 5.6, Claude Sonnet 5.6 and Claude Opus 5.5 always think, and they answer `OfDisabled` with a 400 error whatever the effort level is. For those three, map the toggle to a lower `Effort` under `OutputConfig`, the setting that controls thinking depth, and leave `Thinking` unset. That reduces thinking rather than removing it. Claude Opus 5 does accept `OfDisabled`, but only at effort `high` or lower.